"We have a data agreement with Anthropic, so everything is included," a teammate tells the developer of a chess-coaching app, who is about to add a new Claude API capability. The developer wants to confirm this before shipping.

Two things need checking. The first is which arrangement the organization has, because Anthropic offers three for the Claude API: legacy zero data retention (Legacy ZDR), HIPAA readiness, and Enterprise Frontier Safeguards (EFS ZDR, in beta). The second is whether that arrangement includes the particular capability, since coverage is decided feature by feature. Anthropic's feature eligibility table lists which API features each arrangement covers.

The endpoint alone doesn't settle it. Code execution, for instance, uses `/v1/messages` but is marked "No" in the table and isn't covered by Legacy ZDR. The developer looks up each feature that the app uses under the organization's own arrangement.